**Total beginner here. A forum reply from fall 2024 said the Workbench in Anthropic's Console was for plain prompts only and that tools meant writing code. Did that ever change?**

It did. Anthropic added support for tool use in the Console Workbench on November 20, 2024. Tool use is the feature that lets Claude call tools during a request, and the Workbench is the part of the Console found at https://console.anthropic.com/workbench.

If the reply you found was posted before November 20, 2024, it was written ahead of that addition. From that date, the Workbench supported tool use, so the advice that it handled nothing involving tools no longer applied.